**Interleaved thinking is always on in Claude's Managed Agents, so I planned to get it that way on Microsoft Foundry. Is that listed as supported?**

It isn't. On Microsoft Foundry (hosted on Anthropic), Microsoft Foundry (hosted on Azure) and Claude Models on Google Cloud (Google managed), support for interleaved thinking, Claude's reasoning between tool calls, is listed for the Messages API alone. None of the three has a Managed Agents entry for the feature, so plan on the Messages API there.

You're right that the feature is always on in Managed Agents. The platforms that do list Managed Agents support for it are the Claude API, Claude Platform on AWS and Claude Models on Google Cloud (Anthropic managed). Note that the last is the Anthropic-managed Google Cloud option, distinct from the Google-managed one.